Data that has already been stored still depends on the Cloud KMS key or Cloud Storage bucket that was set at the time, and Anthropic continues to need that resource. For this reason, a customer who replaces, removes, or turns off a setting leaves the previous key or bucket functional in Google Cloud, with its granted access intact. The rule belongs to Enterprise Frontier Safeguards (EFS), the beta offering for Claude on Google Cloud's Agent Platform.